A solutions engineer at a cybersecurity vendor has been asked to evaluate a public sector sales plugin for Claude. His first question is practical: how many tools does it have, and which of them are for looking things up?

The Pursuit plugin in the Claude marketplace lists 24 tools. Five are search and query tools:

- `search-entities`
- `search-contacts`
- `search-documents`
- `search-api`
- `query-graphql`

Three more are retrieval tools:

- `get-document`
- `get-entity-research`
- `get-radar-profile`

These eight are a third of the full set. For context, Pursuit says it monitors 170,000+ public sector entities across council meetings, budget documents, strategic plans and FOIA procurement data. Its listing at claude.com/marketplace/plugins/pursuit gives each tool by name only, without parameters or descriptions.